The `CMA_SANDBOX_WORKSPACE_KEEP` line in `.env` controls idle cleanup, the removal of idle sessions' `/workspace` files, for self-hosted Claude Managed Agents on Docker Compose. A rollback sets it like this, adding the line if it is missing:

```bash
CMA_SANDBOX_WORKSPACE_KEEP=0
```

If you added the line yourself for that purpose, re-enable cleanup by deleting it from the running release's `.env`, not by assigning a value. The default limit is 7 days. Copy wanted files beforehand, because sessions past the limit can lose them within minutes of the change being applied.